**What is lost when a Slack workspace is unlinked from its Claude organization**

Memory, channel configurations, sessions, and the routines set up in a workspace's channels are all part of the Claude data that Claude Tag holds for a paired Slack workspace. One admin action deletes this data with no way to reverse it. An Owner who plans to move the workspace to another Claude organization should expect that loss, because the step that causes it is revoking the pairing.